High-risk changes that need gradual validation can start on 10% of traffic, with metrics and errors monitored as traffic is raised step by step until the rollout either completes or is rolled back; this is a canary deployment. Critical services needing instant rollback can instead get a second full environment, where the new version is deployed as green, tested and given the traffic while blue stays available; this is blue-green. Kubernetes Operations, the example skill in plugin-dev's enterprise-devops sample plugin in anthropics/claude-plugins-official, makes both recommendations.